Sofia leads a support team and used to run Claude usage analyses for her own group. Now that group is unavailable to her. Her admin, Yusuf, wants to see when her permission changed and who changed it.

The Compliance API tracks this permission, called a delegated scope. It is the set of directory groups, or values of one directory attribute, that a member may run Smart Reports on. Smart Reports are aggregate analyses of the organization's usage. A change to the scope is recorded as `claude_insights_resource_access_updated`, and `account_id` names the affected member.

```
GET /v1/compliance/activities?activity_types[]=claude_insights_resource_access_updated
```

The activity appears when an organization admin sets or revokes the scope. It also appears when Smart Reports itself, as a system actor, revokes the scope because the member left the organization. Sofia still works there, so Yusuf checks `actor` for a fellow admin.